**Tracing tool definition JSON back to Python**

Someone reading the JSON tool definition that an MCP server gives Claude may see `{"type": "string", "format": "date"}` for `day`, `{"type": "integer"}` for `hour`, and `"annotations": {"readOnlyHint": true}`. The MCP Python SDK generated all three from Python code such as this:

```python
@mcp.tool(annotations=ToolAnnotations(read_only_hint=True))
async def find_available_rooms(
    day: date, hour: int, people: int = 1
) -> dict[str, Any]:
    """Find rooms that are available for one hour and seat enough people."""
```

The date-formatted string came from the hint `day: date`, the integer from `hour: int`, and the annotation from `ToolAnnotations(read_only_hint=True)`.